**Q: Claude Code says "Your organization's settings need an update." I'm going to ping our admin, but what info should I send so they can act on it?**

That message means Claude Code refused the request without sending your claude.ai login, and your administrator needs to fix the API key helper configuration. To show them which managed sources your machine has, type this at the Claude Code prompt:

```text
/status
```

Copy the `Setting sources` line from the output and include it in your message. If you also see a `Skipped sources` line or a `Partly applied sources` line, copy those as well. They don't always appear, so only send them when they're there.